Stopping an attacker from using an intercepted OAuth authorization code does not have to depend on a client secret. The mechanism that blocks these interception attacks with no client secret required is PKCE, Proof Key for Code Exchange, a security extension to OAuth 2.0. The claim is made by the concept guide `skills/oauth/concepts/pkce.md` in the Zoom plugin, one of the partner-built plugins in Anthropic's GitHub repository anthropics/knowledge-work-plugins.